**Test plan: the approval round trip in a Claude Platform OAuth billing app (Python)**

A billing app on Claude Platform OAuth (beta) first posts its authorization parameters to the pushed authorization request (PAR) endpoint. It then sends the browser to the approval page and handles a callback. These helpers are under test:

```python
import base64, hashlib
from urllib.parse import urlencode

def challenge(verifier: str) -> str:
    digest = hashlib.sha256(verifier.encode()).digest()
    return base64.urlsafe_b64encode(digest).rstrip(b"=").decode()

def approval_url(client_id: str, request_uri: str) -> str:
    query = urlencode({"client_id": client_id, "request_uri": request_uri})
    return "https://auth.claude.com/oauth/authorize?" + query

def accept_callback(q: dict, sent_state: str) -> str:
    if q.get("iss") != "https://identity.anthropic.com/users":
        raise ValueError("missing or wrong iss")
    if q.get("state") != sent_state:
        raise ValueError("state mismatch")
    return q["code"]
```

| Case | Expected result |
| --- | --- |
| Generate a `code_verifier` | Its length is from 43 to 128 characters. |
| Compute `code_challenge` | It has no `=` padding, and the PAR body pairs it with `code_challenge_method=S256`. |
| Start two flows | Each has its own random `state` of at most 2,048 characters, and neither value is reused. |
| Build the PAR body | `response_type` is `code`, and `scope` is `billing:attribution` or `billing:attribution offline_access`. |
| Choose `redirect_uri` | It is identical to a registered URI and no longer than 2,048 characters. |
| Stub a PAR response of HTTP 201 with `request_uri` and `expires_in` | The approval URL holds `client_id` and `request_uri` and nothing more. |
| Callback without `iss` | The handler refuses it. |
| Callback with `iss=https://auth.claude.com` | The handler refuses it, because the issuer value differs from the endpoints' host. |
| Callback with another flow's `state` | The handler refuses it. |
| Valid callback | The handler returns `code`, which the app exchanges at the token endpoint. |